A game studio's tools programmer, Felix, generates the skill files in his project with a script. Over time the script has packed more and more into the header block of one file. After an update, that skill is missing from Claude Code, and he doesn't know which file is at fault.

That header block at the top of the file is called frontmatter. Since Claude Code 2.1.340, skills, commands and agents from a project or plugin don't load if their frontmatter is over 64 KB. The limit concerns the frontmatter, and it applies to all three kinds of file.

To find the culprit, Felix runs this command, which names the file:

```
/status
```

He then trims that file's frontmatter so that it is no longer over 64 KB.